**Same mixed content, different error message?**

*I expected `cannot be mixed with other content` when I put text next to `tool_reference` blocks. On an async call I got some other 400. Why?*

The Claude Messages API picks the error by the kind of result. With async tools, a running result has `status: "running"`, and a late result follows an earlier result of the same call. When either one mixes `tool_reference` blocks with other content, you get ``a `tool_result` that holds a `tool_reference` block`` instead. That error also appears when the reference is the only block in such a result.

To stay clear of `cannot be mixed with other content`, wait until a tool that can return `tool_reference` blocks has finished. Then answer its call with one final result that holds no other blocks.